**Q: How long do memory versions stick around? One of our memories gets edited maybe twice a year.**

Claude Managed Agents memory stores (beta) keep each memory version, the immutable snapshot written on every change, for 30 days from the time it's written. There is one exception: the recent versions of a live memory are always kept, no matter how old they are. A memory that you edit twice a year might therefore have history reaching back well past 30 days.

That exception is for live memories only, and it covers only their recent versions. Other past versions might be deleted after the 30 days, so export versions through the API if you need a longer record.